**Our organization has existed for a year but barely called the Claude API. Why are we throttled below the standard numbers?**

Age isn't the only factor: organizations with limited usage history, like brand-new ones, may start in the Evaluation tier. That usage tier has limits below the standard ones published for the Claude API, and it applies while account history is being established. Anthropic uses these starting limits as part of preventing fraud and abuse. They increase automatically as your organization builds usage history. To see the tier and limits in force for your organization today, open the Rate limits page of the Claude Console at `platform.claude.com/spending/rate-limits`.